`$client->messages->createStream()` is the Anthropic PHP SDK method that streams a Claude API response using Server-Sent Events (SSE). A basic call passes `maxTokens`, `messages` and `model` by name. The returned stream is iterated with `foreach`, and each event exposes a `type` property, which this example prints on its own line.

```php
$client = new Client();

$stream = $client->messages->createStream(
    maxTokens: 1024,
    messages: [['role' => 'user', 'content' => 'Hello, Claude']],
    model: Model::CLAUDE_OPUS_5_6,
);

foreach ($stream as $event) {
    echo $event->type . PHP_EOL;
}
```